Priyanka, a freelance data journalist on an individual Claude plan, wants Claude to install a library while it works on her spreadsheets in Cowork. The install can't reach the registry, and she has been downloading files by hand and dropping them into her folder.

One setting replaces that routine. On individual plans, the network controls for Cowork's shell commands live in **Settings > Capabilities**:

1. Turn on **Use the internet while making files**.
2. Click **Manage** next to **Allowed websites**.
3. Set **Which sites to allow**. The options are **None**, **Standard download sites only** and **Any website**.

For common package registries, **Standard download sites only** is enough. Her colleague on the Free plan sees a shorter screen: there, **Use the internet while making files** appears without **Allowed websites**. On Team and Enterprise plans, an admin sets these options for the whole organization instead.